**How fresh is linked billing usage data in the API?**

*A linked customer ran a bunch of requests an hour ago, and nothing shows when I group by `user_profile_id`. Did I break something?*

Probably not, since an hour is within the normal delay. Data in the Usage and Cost Analytics API, the beta API that platforms use to monitor linked billing customers, typically refreshes within four hours and can take up to 24 hours. Linked billing is the beta arrangement in which your customer links its Claude Console organization and Anthropic bills it directly. Check again after four hours, and allow the full 24 before you conclude that usage is missing.